Thirty minutes, then 1 hour, then 2 hours each time afterward: that is the default spacing at which Claude Code asks Claude about subagents or background shell commands that are delaying a goal's evaluation. The rule behind those numbers is that the wait doubles until it reaches four times the first interval, where it stays. These requests are the check-ins of the `/goal` command, which need v2.1.234 or later. Check-ins delivered at the end of a turn have followed this doubling schedule only since v2.1.239.